Turning on automatic pause changes how a self-hosted Claude Managed Agents server responds to risk detection checks, the reviews of agent sessions by Claude Haiku 5.5. The server pauses an agent when a check finds three or more high-risk sessions in 24 hours. The pause lasts until an administrator resumes the agent. Pausing a flagged agent yourself is also possible.